The Linkly connector for Claude, which links Claude to the Linkly link-management and analytics platform, has seven tools for working with links. They are `create_link`, `get_link`, `update_link`, `delete_link`, `batchDeleteLinks`, `list_links` and `search_links`. Six of the names are written in lowercase with underscores, while `batchDeleteLinks` is written in camel case.